# How to use /ship or /steward on a draft pull request

In Claude Code, `/ship` normally opens a pull request for you. Four situations call for opening it by hand: you want a draft, the pull request comes from a fork, you want your repository's pull request template, or `/ship` doesn't push for you. The commands need Claude Code v2.1.333 or later for GitHub, and v2.1.348 or later for GitLab, Bitbucket, and Azure DevOps.

1. Commit your work on any branch except the default branch, then push it from your shell:

   ```bash
   git push -u origin <branch>
   ```

2. Create the pull request on your code host.
3. Go to the Claude Code prompt. Type `/ship` to get a review first. Type `/steward` if Claude has already reviewed the change.

Either route leads to a watch, which is Claude's continuing work on the pull request. With `/ship`, the watch begins once the review is done. With `/steward`, there is no review and the watch begins when you type the command, with the branch of your own open pull request checked out. The watch lives in your session, so the Claude Code prompt is also where you check on it and stop it. Because Claude acts with your sign-ins, its pushes and comments show your name.

Look at the pull request's labels before step 3. PR Steward is an agent that an organization sets up, and despite the similar name it is not the `/steward` command. When the pull request carries a PR Steward label, take over from PR Steward first and start your watch afterward.

Only run a watch where you trust everyone who can push to your branch or merge to the base branch, because any of them can run programs on your computer with your credentials.